An island-hopping trip planner handles several awkward inputs: ferry timetables published as web tables, fare brochures in PDF, and long conditions of carriage where only the luggage rules matter. The developer had planned a separate parser for each.

All of these match what dynamic filtering in Claude's web fetch tool is particularly useful for. With it, Claude writes and runs code to filter fetched content before it reaches the context window. It suits processing structured data from webpages (the timetables), filtering relevant information from PDFs (the brochures), extracting specific sections from long documents (the luggage rules), and reducing token costs on large documents.

In a Messages API request, the planner selects `web_fetch_20260209` or later:

```python
tools=[{"type": "web_fetch_20260318", "name": "web_fetch"}]
```

Dynamic filtering works with Claude 4.6 and later models, such as `claude-opus-5-6`, and Claude Mythos Preview. Azure-hosted Microsoft Foundry deployments don't support it.